Hooks in Code sessions on Windows changed in Claude Desktop v20.24353.0 (2027-01-05): a hook that is a `.sh` file began to need Git Bash. Without Git Bash such a hook doesn't run, and if it is a `PreToolUse` hook, it blocks its tool call. Installing Git Bash has a prerequisite. Hooks written for PowerShell should first get `shell` set to `powershell`, or they can stop blocking.

```json
"shell": "powershell"
```